Claude Models on Google Cloud (Anthropic managed) matches the Claude API and Claude Platform on AWS in its support for web domain restrictions, which limit the hosts that `web_search` and `web_fetch` reach. The Messages API is Available there, and Managed Agents is in Beta. Claude Models on Google Cloud (Google managed) belongs with Microsoft Foundry instead, since only the Messages API is listed for it. All models are supported in each case.